**What goes in a `fallback` block when I echo it back? Does `trigger` matter?**

In a beta Messages API request (`POST /v1/messages`), an echoed `fallback` block goes in `messages[].content` and has `type: "fallback"`, a `from` object and a `to` object. Each of those objects identifies one hop of the fallback transition through a `model` field. With placeholders for the model names from the earlier response:

```json
{
  "type": "fallback",
  "from": {"model": "<model in the response's from>"},
  "to": {"model": "<model in the response's to>"},
  "trigger": null
}
```

`trigger` is optional. It is the response block's `trigger` echoed verbatim, and the server accepts and ignores it, so any object or `null` is allowed. Position deserves more care: keep the block where it originally appeared in the assistant turn.